`text_editor_20250429` changed what Claude's text editor tool was called. In this release of April 29, 2025, made for Claude 4, the tool name was updated to reflect an architecture based on `str_replace`, the command that replaces an exactly matching piece of text in a file. A Messages API request using the later `text_editor_20250728` version gives the name as follows:

```json
{
  "type": "text_editor_20250728",
  "name": "str_replace_based_edit_tool"
}
```